**Question:** I count two identically named spans for each Claude call. How do I tell which is which, and should I disable something?

**Answer:** The matching names are expected: the span that the Anthropic SDK emits in your application and the span from the Claude API share one name for the same request. Distinguish them by span kind or by the `service.name` attribute. A different cause is possible too. If a second library also instruments the SDK with OpenTelemetry, switch off one of the two. To silence the SDK's own spans for a Python client:

```python
quiet_client = Anthropic(open_telemetry=False)
```

Setting `ANTHROPIC_OPEN_TELEMETRY=false` in the environment also turns them off.